# Four loosenings before you ship a Safety Cases reader in Python

A reader for Anthropic's Safety Cases (records of flagged messages that need your response) often fails by being too narrow. Start from this Python SDK poll of the Safety Cases API, which is in beta as part of the Compliance API. It uses a Console Admin API key created while the API was available to your organization; on Claude Platform on AWS or Claude Models on Google Cloud (Anthropic managed), use your own credentials and base URL.

```python
import os
import anthropic

client = anthropic.Anthropic(api_key=os.environ["ANTHROPIC_ADMIN_KEY"])
cases = client.beta.compliance.review.cases.list(
    updated_at_gte="2026-11-23T18:15:34Z",
    order_by="updated_at",
    order="asc",
    limit=100,
)
for case in cases:
    print(case.id, case.status.type, case.updated_at)
```

1. **Allow more than 100 results.** `limit` sizes each page, and the `for` loop keeps fetching pages.
2. **Allow changes, not only arrivals.** The `updated_at[gte]` filter returns Safety Cases that opened, closed or got a Safety Notice (a message from Anthropic) since the given time. Switching to `created_at` loses later closures and notices, and it can skip a new Safety Case.
3. **Allow unknown content.** A Safety Case has `organization_id`, `workspace_id`, `status`, `created_at`, `updated_at`, `policy_categories` (for example `["cyber"]`), `enforcement_action` (which can be `null`) and `transcripts`. Anthropic can add fields, categories, enforcement action types and close reasons, so none of these should cause a rejection.
4. **Allow file-style values if the code also reads your bucket.** Anthropic can write Safety Case files to your cloud account. There, `status.reason` may be `null`, although the API always supplies one for a closed Safety Case. Times come in whole seconds instead of fractions, and `created_at` may be a little earlier. A file's `updated_at` moves only when Anthropic writes the file, whereas the API's also moves when a Safety Notice names the Safety Case.